**Help desk thread: "The log says ok, but my branch is empty"**

**Developer:** My agent on our self-hosted Claude Managed Agents server finished its task. The first push was refused, and the second shows `outcome` `ok` in the `git push ref` log line. I see no new commits on the Git host. Which should I believe?

**Administrator:** Believe the host. That log line can show `ok` for a push that the host rejected, so work counts as saved only once you see it on the branch there.

As for the first refusal, our settings file has this:

```yaml
git:
  allowed_hostnames:
    - github.com
  allowed_push_refs:
    - refs/heads/agent/
```

The trailing `/` covers all branches under `agent/`, so `agent/fix-tests` passes and `main` doesn't. Did your prompt name a branch?

**Developer:** No. I assumed the agent knew the allowed ones.

**Administrator:** The server names them to the agent only after refusing a push. Put the target branch in the prompt.

**Developer:** Could you add `main` to the list and save me a merge?

**Administrator:** Consider what that grants. An agent can force push to any branch that `git.allowed_push_refs` allows, and that can erase the branch's history. The same holds today for every branch under `agent/`. Our server can't block a force push; only the Git host can, so `main` would need protection on the host.

**Developer:** My next job is only a code review.

**Administrator:** A server whose settings leave out `allowed_push_refs` gives agents read-only access, which is all a review needs. Ours keeps the key because other teams want changes on review branches.